**Q: Testing the Streamlit bot from Anthropic's customer support agent guide, I saw "An error occurred:" in the chat instead of a traceback. What caught the exception?**

`generate_message`, the method of the Python `ChatBot` class that calls Claude. It wraps `messages.create` in `try`/`except` and returns a dictionary on failure:

```python
try:
    response = self.anthropic.messages.create(
        model=MODEL,
        system=IDENTITY,
        max_tokens=max_tokens,
        messages=messages,
        tools=TOOLS,
    )
    return response
except Exception as e:
    return {"error": str(e)}
```

`process_user_input` then checks the returned value for `"error"` and hands back an error string in place of a reply:

```python
if "error" in response_message:
    return f"An error occurred: {response_message['error']}"
```

The check runs after the initial API call and again after the follow-up call that sends a tool result, so either one could have produced your message.